**Answering an agent's permission question from another service**

At a logistics company, Tomás runs agents with the Claude Agent SDK for TypeScript, but approvals come from shift supervisors in a separate web console that delivers its answers through its own channel. He keeps a homemade lookup table to guess which approval belongs to which question, and he has no way to stop the SDK from replying by itself when his callback returns.

Version 0.3.199 addressed both problems in `canUseTool`, the callback that receives permission prompts for tool calls. It added `requestId` to the callback's options, for correlating out-of-band permission responses, meaning answers that travel outside the callback's return value. It also added support for returning `null`, which suppresses the SDK's automatic control response.

Tomás forwards `requestId` to the console with the question, returns `null` from `canUseTool`, and uses the same ID to match the supervisor's decision to the request.